**How often a long session hears about its mode**

Across a long conversation with fan-out left on, Anthropic's Python orchestration mode example for the Claude API sends the whole mode description once and only a one-line reminder afterward. The whole text is `MODE_ENTER`, delivered behind the very first user message because the agent is constructed with `mode_on` defaulting to `True`. The reminder is `MODE_REFRESH`, and its spacing in user turns is the constant `TURNS_BETWEEN_REFRESHERS`. Both are mid-conversation system messages, which need a model and platform that support them.

```python
class ModeAgent:
    def __init__(self, model: str, mode_on: bool = True):
        self.model = model
        self.mode_on = mode_on
        self.messages: list[dict] = []
        self._mode_announced = False
        self._exit_pending = False
        self._turns_since_reminder = 0
```